**Q: Is there a way to step out of all client matters in litigation-legal without closing anything?**

Use `/litigation-legal:matter-workspace none`. This subcommand of the `matter-workspace` skill, in the litigation-legal plugin of Anthropic's claude-for-legal repository, detaches you from any active matter so that work happens at practice level only. It does this by editing the practice-level CLAUDE.md, the file that holds the practice profile, and setting its `Active matter:` line to `none — practice-level context only`. The skill instructs Claude to confirm the change with you. Archiving is a different operation, handled by the `close` subcommand, and `none` only changes that one line.